Setting up Google Cloud access for Claude Tag can be split between two people. Whoever manages the Google Cloud project can receive the values from Claude's admin settings and configure Google Cloud with them. The connection itself has to be made by an organization Owner or by an admin holding full Claude Tag management permission. That person opens **Claude Tag** in the admin settings sidebar, goes to **Federated agent access** at `claude.ai/admin-settings/claude-tag/federated-cloud-access`, and works in the section named **Cloud roles**.